**Exact command for the final cutover? Claude Enterprise MCP tunnel, Docker Compose, no-gap method.**

Run this in the same shell and deployment directory as the earlier steps, where `OLD` names the first Compose project and `NEW` names the second:

```bash
docker compose -p "${OLD:?}" stop tunnel-client && docker compose -p "${OLD:?}" down &&
  sed -i."${NEW:?}" '/^COMPOSE_PROJECT_NAME=/d' .env && rm ".env.$NEW" &&
  printf '\nCOMPOSE_PROJECT_NAME=%s\n' "$NEW" >> .env && unset OLD NEW
```

The chain stops the old tunnel client, removes the old project, and saves the new project's name in `.env` as `COMPOSE_PROJECT_NAME`. It finishes by clearing both variables. Use it only after the new project has passed its proxy log check, its tunnel client log check and the tool-call test.